# Claude Code Base Action on Amazon Bedrock: questions and answers

The Claude Code Base Action (`anthropics/claude-code-base-action`) is a GitHub Action that runs Claude Code in a GitHub Actions workflow. These answers cover what changes when it talks to Claude through Amazon Bedrock.

**Can a Bedrock workflow authenticate with an Anthropic API key?**
No. An API key or OAuth token is what the direct Anthropic API, the action's default method, requires. Bedrock relies on OIDC (OpenID Connect) authentication only, and the same holds for the third method, Google Vertex AI.

**Is model access in one AWS region enough?**
Not always. Bedrock applies cross-region inference profiles to certain models automatically, and such a profile uses several regions. For a model handled this way, you need to request access to the Claude models in all of the profile's regions and have those requests granted.

**Do I have to supply the Bedrock endpoint?**
You do not. The URL is derived from the `AWS_REGION` environment variable. With the region `us-west-2`, the result is `https://bedrock-runtime.us-west-2.amazonaws.com`.

**How do I use a different endpoint?**
Set the `ANTHROPIC_BEDROCK_BASE_URL` environment variable. Its value replaces the URL that would otherwise be built from `AWS_REGION`.

**Under what license is the action distributed?**
It is licensed under the MIT License. The repository's LICENSE file has the details.